For a command-line commit message writer, the wish list has three items: words appear in the terminal as Claude produces them, the whole reply is available afterwards along with its usage, and the API is called only once.

The Claude API C# SDK covers all three with one loop, given a `client` and a `MessageCreateParams` object named `parameters`:

```csharp
var aggregator = new MessageContentAggregator();
await foreach (RawMessageStreamEvent streamEvent in client.Messages.CreateStreaming(parameters).CollectAsync(aggregator))
{
    if (streamEvent.TryPickContentBlockDelta(out var delta) &&
        delta.Delta.TryPickText(out var text))
    {
        Console.Write(text.Text);
    }
}
Message message = aggregator.Message();
```

The `if` block prints each text fragment live. Meanwhile `CollectAsync` lets the `MessageContentAggregator` collect the events, and `message` ends up holding content, tool inputs, stop reason and usage. Since every pass over a stream sends a new request, the tool must not iterate again or add `.Aggregate()`.